The minimal `client.Beta.Agents.New` call in Go fills four fields of `anthropic.BetaAgentNewParams` to create a Claude Managed Agents agent. `Name` is a plain string, `Model` is a config struct, `System` is wrapped in `anthropic.String`, and `Tools` is a slice, shown here as a variable `tools` of type `[]anthropic.BetaAgentNewParamsToolUnion`. In production this call belongs in setup, outside the request path.

```go
agent, err := client.Beta.Agents.New(ctx, anthropic.BetaAgentNewParams{
    Name:   "Coding Assistant",
    Model:  anthropic.BetaManagedAgentsModelConfigParams{ID: "claude-opus-5-6"},
    System: anthropic.String("You are a helpful coding assistant."),
    Tools:  tools,
})
```